**Q: I've been maintaining MCP servers for a while. Am I right that Claude already supports the newest spec, the one with the stateless core?**

Yes. In its September 25, 2026 article "Build plugins for Claude," Anthropic stated that Claude supports the latest MCP spec, which is commonly referred to as MCP 2.0 and includes a stateless core. "Latest" reflects the state of the spec on that date.

This is relevant to plugin developers because plugins for Claude package MCP connectors, Agent Skills, or both, and a remote MCP server can be submitted to the Claude directory as a single MCP connector.